**Design note: what our hand-written Claude loop must guarantee**

Our scheduling service calls the Claude API from Python with model `claude-opus-5-6` and manages tool use itself. This note assigns each of the protocol's five pieces to a place in the code.

| Piece | Role in the service |
|---|---|
| `tool_use` blocks | Claude's requests to run a tool, read from `response.content` |
| `tool_result` blocks | The output our code returns |
| `tool_use_id` matching | Ties each output to its request |
| `stop_reason` checking | Decides whether the loop continues |
| `is_error` signaling | Marks a result as a failure |

**Continuation rule.** The loop runs for as long as `response.stop_reason == "tool_use"`. Each pass executes the requested tools, appends Claude's content as an assistant message, appends the results as a user message, and calls the API again.

**Matching rule.** A response can hold several `tool_use` blocks, so every result takes its `tool_use_id` from the `id` of the specific block that asked for it.

In this sketch, `client` is `anthropic.Anthropic()`, `tools` holds the tool definitions, and `run_tool(name, tool_input)` is our dispatcher.

```python
def ask(messages):
    return client.messages.create(
        model="claude-opus-5-6", max_tokens=1024,
        tools=tools, messages=messages,
    )

response = ask(messages)
while response.stop_reason == "tool_use":
    results = [
        {
            "type": "tool_result",
            "tool_use_id": block.id,
            "content": json.dumps(run_tool(block.name, block.input)),
        }
        for block in response.content
        if block.type == "tool_use"
    ]
    messages.append({"role": "assistant", "content": response.content})
    messages.append({"role": "user", "content": results})
    response = ask(messages)
```

**Open item.** The sketch omits the fifth piece. Before release, each `run_tool` call needs a `try`/`except` that returns the exception text with `"is_error": True`.